**Need a hardening checklist for the image and runtime of a self-hosted Claude Managed Agents sandbox. What goes on it?**

Start from two facts about this beta feature. Tools execute inside your sandbox with whatever permissions your process has, and Anthropic neither inspects nor verifies your sandbox image. Image quality and runtime hardening are therefore yours. The checklist:

- Apply least privilege to the user that the process runs as.
- Run as a non-root user.
- Drop Linux capabilities that aren't necessary.
- Make the root filesystem read-only.
- Mount only the directories that your tools require.

Because Anthropic does not examine your image or runtime, a supply-chain compromise in the image cannot be detected from Anthropic's side.